**New to Python tooling here. What's the package for calling Claude called, and how should I set up a clean folder for it?**

The Anthropic Python SDK is installed under the package name `anthropic`. A starter project takes three lines:

```bash
mkdir claude-quickstart && cd claude-quickstart
python3 -m venv .venv && source .venv/bin/activate
pip install anthropic
```

The first line makes a directory named `claude-quickstart` and moves into it. Next, `python3 -m venv .venv` creates a virtual environment, which is a project-specific place for Python packages, and `source .venv/bin/activate` switches it on. Run `pip install anthropic` last, so that the SDK is installed while the environment is active. You can then write Python code in that folder that calls the Claude API.